A newly hired frontend developer is the only person on her team whose Claude sessions fail while downloading the code. Her colleagues use the same repository and the same servers without trouble.

The team has a Claude Code self-hosted environment (public beta on Team and Enterprise plans), whose runners execute cloud sessions with the Anthropic git proxy turned on by `--use-anthropic-git-proxy`. For user sessions, the proxy relies on the GitHub OAuth token stored for whoever created the session. When the creator has no working GitHub connection on claude.ai, the clone fails and the git error contains:

```
GitHub authentication required. Please reconnect your GitHub account.
```

She needs to connect or reconnect GitHub in her own claude.ai settings. After that, the operator restarts the runners that failed her sessions, and she sends a message in each session or an Owner selects **Retry**.